**How to verify and roll back agent memory**

These steps follow the memory recommendations in Anthropic's "Zero Trust for AI Agents" guide. They combine context integrity validation, which means checking persisted context before use, with preparation for recovery from memory poisoning.

1. **Record provenance on write.** Tag every memory element with its source and the conditions under which it was added. This source attribution shows where each element originated.
2. **Hash the content and store the hashes elsewhere.** Cryptographic hashes detect unauthorized modification. Keep them in tamper-resistant logs that are separate from the memory content itself. Hashes and attribution together let you identify tampering and quarantine memories derived from untrusted sources.
3. **Validate on every retrieval.** A check performed only at storage time is not enough.
4. **Reject on failure.** When validation fails, refuse the suspect context and alert the security team instead of letting it proceed.
5. **Version the store.** A versioned memory store lets you roll back to a known-good state once poisoning is detected.
6. **Quarantine before deleting.** Isolate suspected content so that it can be analyzed forensically first.
7. **Rehearse and set criteria.** Test rollback procedures before an incident occurs, and define clearly when a full memory purge is warranted and when targeted remediation is enough.

The guide also points to checkpoints as a rollback mechanism. A checkpoint captures the state before each edit, and the rewind feature returns to a known-good state. Rewind is invoked with Esc+Esc or with this command:

```
/rewind
```

Code changes, conversation state, or both can be restored, independently of each other.